Nadia is a product manager who has the source for her team's iPhone app on her Mac. She wants to see the new sign-up screens working before a meeting and has never set up a test run with Claude.

Claude Code Desktop handles this through its iOS Simulator pane, a public beta on macOS that shows the app running in Apple's iOS Simulator beside the conversation. With Xcode and its iOS platform installed, Nadia opens the **Code** tab and starts a session with the app's project as the project folder. Any project that builds an app for the iOS Simulator qualifies. She then words the task around running or verifying the app:

```text
Build the app and run it in the simulator to check the onboarding flow.
```

The pane opens once the app starts in a simulator.